When Claude checks a directory of saved notes before it starts a task, the request behind that behavior is a `/v1/messages` call with the `memory` tool included. That combination of endpoint and tool is the scope of two eligibility statuses on Claude Platform. One is zero data retention, which is eligible but restricted for Covered Models; the other is HIPAA, which is simply eligible. The feature these statuses describe is the memory tool, whose file operations run in the developer's own application.